**Four mistaken assumptions about dreams in Claude Managed Agents**

A dream is an asynchronous job in which Claude reads an agent's memory store together with past session transcripts and writes a new, reorganized store. Dreams are in research preview on the Claude API. Each assumption below sounds reasonable and is wrong.

**"My Managed Agents beta header already covers dreams."** It does not. A request that carries only `managed-agents-2026-04-01` has no access to dreams. The dream endpoints require `dreaming-2026-04-21`.

**"Only 5-series models can dream."** Three Claude 4-series models are on the supported list: Claude Opus 4.8 (`claude-opus-4-8`), Claude Opus 4.7 (`claude-opus-4-7`) and Claude Sonnet 4.6 (`claude-sonnet-4-6`). A team that has standardized on one of them can name it as the dream's model.

**"A dream has one fixed price."** The tokens that a dream uses are charged at the standard API token rates of whichever model was selected for it. A dream on Claude Sonnet 4.6 is billed at Claude Sonnet 4.6 rates, and one on Claude Opus 4.8 at Claude Opus 4.8 rates, so the model choice is also a pricing choice.

**"Transcripts go away once a dream has mined them."** A dream never deletes or modifies its inputs. Sessions are stateful resources, and a transcript stays stored until the developer deletes it. The session that runs the dream's own pipeline is also kept: it is archived, not deleted, when the dream reaches a terminal state. Dreams are not eligible for zero data retention (ZDR), a status that covers `/v1/agents`, `/v1/sessions` and `/v1/environments`. Self-hosted Managed Agents under Legacy ZDR is the only exception.